**Cloud identity of the Agent Proxy pod**

The cloud identity attached to the Kubernetes pod of the self-hosted Agent Proxy (public beta) passes its permissions to any Claude Code session that uses it. Before allowing sessions to use it, apply the cloud identity limits and turn on best-effort blocks on dangerous cloud calls. The limits for protecting the Agent Proxy VM and its disk aren't only for VMs: they also apply to each cluster and cloud account that hosts the proxy, a runner that sessions run on, or the orchestrator that starts runners.